**Q: I'm building a small admin dashboard in Go and would love to show the requests for higher spend limits in our organization. Can the SDK read those?**

It can. The Anthropic Go SDK calls them spend limit increase requests, and the beta service is `client.Beta.Organization.SpendLimits.IncreaseRequests`. `List` takes an `anthropic.BetaOrganizationSpendLimitIncreaseRequestListParams` query, sends GET /v1/organizations/spend_limit_increase_requests and returns a `*pagination.PageCursor[anthropic.BetaSpendLimitIncreaseRequest]`. `Get` takes a request ID string, sends GET /v1/organizations/spend_limit_increase_requests/{spend_limit_increase_request_id} and returns one `*anthropic.BetaSpendLimitIncreaseRequest`.

```go
var query anthropic.BetaOrganizationSpendLimitIncreaseRequestListParams
page, err := client.Beta.Organization.SpendLimits.IncreaseRequests.List(ctx, query)

req, err := client.Beta.Organization.SpendLimits.IncreaseRequests.Get(ctx, spendLimitIncreaseRequestID)
```

Although the Go service is nested under `SpendLimits`, the URL is not nested under /spend_limits.